# Reference Notes: Directories, Shell State and Helper Scripts in Claude Code 1.0

Claude Code runs shell commands through its Bash tool and keeps configuration on disk. Four questions cover how the 1.0 releases changed that machinery.

**Which directories can Claude Code work in?**
Version 1.0.18 added the `--add-dir` CLI argument for specifying additional working directories. The `/add-dir` command learned tilde (`~`) expansion in 1.0.42.

**Can the directory for bash commands be held fixed?**
The environment variable `CLAUDE_BASH_MAINTAIN_PROJECT_WORKING_DIR`, introduced in 1.0.18, freezes the working directory for bash commands. That release also supported streaming input without requiring the `-p` flag.

**Where did files on disk move?**
Support for `XDG_CONFIG_HOME` was added to the configuration directory in 1.0.28, a release that also began resizing images before upload to prevent API size limit errors. Shell snapshots were relocated from `/tmp` to `~/.claude` in 1.0.48, with more reliable Bash tool calls as the stated reason. The same version gave the Bash tool progress messages drawn from the last 5 lines of command output and extended Vim mode with c, f/F and t/T.

**Which settings name helper scripts for AWS token refresh?**
Version 1.0.53 added two. A foreground operation such as `aws sso login` belongs with `awsAuthRefresh`, whereas `awsCredentialExport` is intended for background operation with an STS-like response.